A food bank's volunteer-scheduling bot attaches a shift calendar once a coordinator signs in. Drafting the message that switches the calendar on, the developer looks for a place to type the server's address and token.

That message has no such place. When an MCP connector server is added mid-conversation on the Messages API (beta, with `inline-tools-2026-09-15` plus either `mcp-client-2026-09-15` or `mcp-client-2026-11-21`), connection details belong in the request's `mcp_servers` list. In Python, for a model such as Claude Opus 5.6:

```python
mcp_servers=[
    {
        "type": "url",
        "url": "https://mcp.example.com/calendar",
        "name": "calendar",
        "authorization_token": "YOUR_TOKEN",
    },
],
```

The `tool_addition` block in the appended system message never holds a URL or token. Its `definition` just names the server:

```json
{ "type": "mcp_toolset", "mcp_server_name": "calendar" }
```

Requests that use the MCP connector keep the connector's data retention terms, and this one is no exception.